Three records of a dynamic workflow run in Claude Managed Agents (beta) can be read without a paid turn: the phases in `workflow_run.created`, each thread's first input (an `agent.thread_message_received` on the thread's own stream), and the `system` on the thread's `agent` when the workflow defined that agent. A thread is one agent's isolated event stream in the session. Side by side, these records show how the run divided the work and what every thread was told at the start.